**Why a gateway trust prompt reappears in Claude Code**

Developers who signed in to their organization's self-hosted gateway with `/login` sometimes have to repeat that command and accept a trust prompt a second time. Where the gateway's policy contains settings that need approval, the approval dialog returns too, once the new certificate has been accepted. The trigger is a renewed or rotated TLS certificate on the Claude apps gateway. Administrators prepare for it by posting the new certificate's fingerprint next to the current fingerprint before they make the switch.